**`billing_policy` in Linked billing**

`billing_policy` is the per-request setting that selects who pays under Linked billing, the Claude Platform beta launched on November 17, 2026 with the `user-profiles-billing-2026-10-01` header. Linked billing lets an app's customers pay for Claude usage through their own Claude organization. After a customer had linked that organization, the developer set `billing_policy` on each `/v1/messages` or `/v1/chat/completions` request. The customer kept two controls in the Claude Console: a spend cap for the app, and the option to unlink it.